# Migration note: stop appending to `tools` between turns (Python SDK)

Many clients of the Claude Messages API handle a newly discovered tool by pushing it onto the `tools` list before the next call. Because `tools` leads the cached prefix, that edit invalidates the prompt cache for the whole conversation. The beta alternative leaves the list frozen and delivers changes through appended system messages.

**Step 1: sort the tools.** Anything known at the first request stays in `tools`; add `defer_loading: true` to hold one back until a `tool_addition` reference offers it. Only tools that turn up later, or whose definitions change, get defined by value.

**Step 2: leave one tool non-deferred.** This prevents a later definition from changing how the rendered prompt begins. A tool search tool qualifies.

**Step 3: call the beta endpoint.**

```python
client = anthropic.Anthropic()

messages.append({
    "role": "system",
    "content": [{
        "type": "tool_addition",
        "tool": {"type": "tool_definition", "definition": new_tool},
    }],
})

response = client.beta.messages.create(
    model="claude-opus-5-6",
    max_tokens=1024,
    betas=["inline-tools-2026-09-15"],
    tools=fixed_tools,
    messages=messages,
)

for block in response.content:
    if block.type == "tool_use":
        print(block.name, block.input)
```

Here `messages` ends with a user turn before the append, `fixed_tools` is the unchanging list, and `new_tool` is a dictionary with `name`, `description` and `input_schema`.

**Step 4: drop the redundant header.** `inline-tools-2026-09-15` also covers additions and removals by reference, which makes `mid-conversation-tool-changes-2026-07-01` unnecessary beside it. Amazon Bedrock and Claude Models on Google Cloud (Google managed) are listed only for that other header.

**What stays the same.** The dispatch loop needs no new branch. From the appended message onward, `claude-opus-5-6` calls the new tool through an ordinary `tool_use` block carrying `id`, `name` and `input`.